**Dismissing Claude's reviews: the last step of turning off Claude Approvals**

Dismissing Claude's reviews is the fourth and final step when you turn off Claude Approvals, the GitHub check that reports who still has to approve a pull request. On every open pull request that Claude approved, dismiss that review in GitHub. The step is needed because GitHub can otherwise continue to count those approving reviews. Do it after you have stopped requiring the check and turned Approvals off.